**A coworker swears cached prompts are half the price on Claude Sonnet 5.6 compared with Sonnet 5. Both list $2 input, so how could that be?**

Your coworker is right about cache reads. A prompt cache read is billed as a percentage of the base input price, and the percentage varies by model:

- **10%:** Claude Sonnet 5
- **5%:** Claude Sonnet 5.6, Claude Sonnet 5.5, Claude Opus 5.6, Claude Opus 5.5
- **2.5%:** Claude Fable 5.2, Claude Fable 5.1, Claude Mythos 5.2, Claude Mythos 5.1

Apply those to the shared $2 per million tokens. Ten percent gives $0.20 per million on Claude Sonnet 5, and five percent gives $0.10 on Claude Sonnet 5.6. The claim covers cache reads; uncached input has the same base price on both.